Under-ordering is the risk when a seasonal multiplier rests on a period in which the item was unavailable. Units sold during a stockout fall short of real demand, so a factor calculated from them sizes this year's order too small. To catch this, Anthropic's inventory-planner skill, in the Small Business plugin, directs Claude to look for a stockout in the year-ago window being compared and, if there was one, to report the problem and leave the factor unapplied.